`clickup_search`, `clickup_get_workspace_hierarchy` and `clickup_get_workspace_tasks` are three tools of the ClickUp connector for Claude, which links AI agents like Claude to a user's ClickUp workspace. They serve for searching and viewing that workspace. As the names indicate, the first searches, the second gets the hierarchy of the workspace, and the third gets the tasks in the workspace.